A swimming coach has thirty children finishing the season and wants each of them to go home with something on paper. Typing every name into a template, saving each copy and checking that the layout has not shifted would take an evening.

Certificate Maker, a plugin in the Claude marketplace, is built for this job. It turns a list of names into certificates to print. Each person on the list gets one finished page, and all the pages share the same design, so the first swimmer's certificate matches the thirtieth. Every page carries the reason for the certificate, the date and lines to sign on.

The coach can find the plugin at claude.com/marketplace/plugins/certificate-maker, where the listing has an "Add to Claude" button. A list of thirty names yields thirty pages.